A game studio is building an agent that triages bug reports, many of which include screenshots. The agent runs on Claude Managed Agents through Amazon Bedrock. The studio's bug tracker stores screenshots online, and the first design simply forwards those links as image sources.

Managed Agents on Amazon Bedrock does support vision, Claude's ability to read images, and it does so for all models. The condition is the source type: base64 sources only. A link to a hosted screenshot is not an accepted image source on this platform.

The studio's integration should fetch each screenshot from the tracker, convert it to base64 (a text encoding of the image bytes), and supply that encoded data to the agent. Vision is always on in Managed Agents, so nothing has to be enabled first.